Resuming a saved session in a meal-planning app fails on every attempt. The developer wrote a custom stream parser, and the database column for one long, unreadable string cuts it short.

```text
messages.{i}.content.{j}: Invalid `signature` in `thinking` block
```

Claude's thinking appears in Claude API responses as thinking blocks (`thinking`) and redacted thinking blocks (`redacted_thinking`). The long string is a thinking block's signature. This 400 error means the signature was cut short, changed or sent empty.

The app must store the whole signature. When streaming, it builds the message with the SDK's helper so that the `signature_delta` event is kept. It sends each assistant turn back exactly as it came, `redacted_thinking` blocks included. A thinking block can't be written by hand. Anthropic's Thinking blocks reference covers both block types, their summaries and signatures, how they stream, and how to send them back.